**What should be on my checklist before connecting an OAuth-based MCP server to self-hosted Claude Managed Agents?**

Besides allowing the Model Context Protocol (MCP) host itself, store its tokens in an `mcp_oauth` vault credential and confirm two things.

**Encrypted storage.** The server refuses the credential unless it has an encryption key or a secret manager. Kubernetes and Docker Compose installs set the encryption key for you.

**A reachable token endpoint.** Its exact hostname has to be in `mcp.allowed_hostnames`:

```yaml
mcp:
  allowed_hostnames:
    - mcp.example.com
    - login.example.com
```

If the token endpoint is left off, the server has no way to refresh the access token, and the agent loses access when that token expires.